**gcloud one-liner to prove our EFS bucket is receiving data?**

For Enterprise Frontier Safeguards (EFS, in beta) on a Cloud Storage bucket, send test requests with no sensitive data to the workspace, then list `slab/`. Fill in the `bucket_name` and `organization_id` values from your apply command:

```bash
gcloud storage ls gs://<bucket_name>/<organization_id>/safeguards-data/slab/
```

Objects in that listing show that Sealed Safety Data is arriving. They prove nothing about Transcripts or Safety Cases, so don't treat them as confirmation for those. If the command keeps ending with "One or more URLs matched no objects.", contact your Anthropic account team.